An open-source maintainer reviews forks from strangers. One fork contains a symbolic link pointing at a home directory, and her simple check that a path starts with the repository folder would let it through.

The `deny_reads_outside_repo` hook in the Claude Cookbook scheduled repository reviewer (Claude Agent SDK, Python) handles that case. It is a `PreToolUse` callback that sees every `Read`, `Grep` and `Glob` call. It takes the call's `file_path` or `path`, expands `~`, anchors relative paths at the repository, and resolves symlinks before comparing:

```python
candidate = Path(raw).expanduser()
if not candidate.is_absolute():
    candidate = repo / candidate
candidate = candidate.resolve()
outside = not candidate.is_relative_to(repo)
```

A path that lands outside is denied, including one reached through an in-repository link. The hook also denies any `Glob` pattern that starts with `/` or `~`, carries a `..` segment, or contains a `{` brace.